**Questions and answers for managers and recruiters: the tl;dv connector for Claude**

*What is it?*
It is a connector that lets Claude answer questions about meetings recorded by tl;dv, an AI notetaker and meeting recorder.

*What does its listing say Claude can be asked to do?*
The listing names four broad jobs. Claude can be asked to pull a meeting's minutes, to extract the action items and decisions, to draft follow-ups, and to search the user's meeting history.

*How can the meeting history be searched?*
Three ways are named: by topic, by client or by speaker.

*Which tools does the connector provide?*
There are five: `search-meetings`, `get-meeting-transcript`, `get-meeting-notes`, `get-meeting-metadata` and `get-user-profile`.

*What is suggested for someone who leads a team?*
One suggestion is a recap of a standup or team meeting, as in "What did the team commit to in Tuesday's standup?" Another is preparing a 1:1 (a one-to-one meeting) or a performance review from past 1:1s, as in "Summarize my 1:1s with Dani over the last quarter."

*Are webinars and training covered?*
Yes. The listing suggests turning a webinar or training call into notes, and its sample request is "Key points from Thursday's onboarding session."

*What is suggested for recruiting?*
The suggestion is to screen interviews by setting candidates' answers side by side. The sample wording is "Compare how each candidate answered the design question."